**What does Anthropic think AI could do for a drug discovery team, and how soon?**

Anthropic sets the horizon at six months. Its Enterprise AI Transformation Guide for Life Sciences closes with a vision titled "AI-first enterprises that reshape life sciences," which says that six months from now an organization could look different. For research teams, the picture is that discovery timelines shrink by months. The mechanism Anthropic describes is AI agents that synthesize decades of scientific literature and surface novel targets. This is a forward-looking scenario of what could happen within that period, and Anthropic presents it as a vision, not as a measured result from a particular company.